Is anyone waiting for the answer? That question sorts Claude API traffic into two groups. A chat reply or another user-facing response has someone waiting, so it stays synchronous. Rescoring an evaluation set, backfilling past data or running a job on a schedule has no audience in the moment, and such work can accept asynchronous delivery. The feature for the second group is batch processing. Its 24-hour window marks the point of expiry and carries no service-level agreement (SLA), which is the reason interactive traffic does not belong there.